**Q: How much disk does a self-hosted Claude Managed Agents restore need? And is there anything else to line up besides the backup and its key?**

Budget space for two databases. The backup goes into a second database, and your current one stays on disk until you delete it, so both exist at once.

Beyond the backup, its key and the `age` tool (version 1.4.0 or later) that decrypts it, get these ready:

- The old release's archive and settings, with that release's files prepared.
- Idle cleanup turned off.
- On Kubernetes deployments, a database administrator login. You'll use it to create, rename and delete databases during the restore.